After every client call, Tomás, an account manager at a translation agency, repeats the same chores by hand: he finds the right job on his team's board, changes its dates, hands it to a translator and leaves a note for colleagues. He would like an assistant to make those edits for him.

The monday.com AI Connector is meant for this. According to its listing in the Claude marketplace, it brings monday.com's core platform capabilities directly to agents and AI assistants. It supports searching boards, creating and updating items and columns, assigning owners, setting timelines and posting updates. Each of Tomás's chores has a counterpart there: search, set a timeline, assign an owner, post an update.

The listing says these capabilities enable work management and CRM use cases across teams and departments, so the same connector is relevant to his agency's production staff as well as its sales side.